`MessageParam::user([...])` builds a user message in the Anthropic Rust SDK and can hold several content blocks, which are the individual parts of a message. One combination is a reference to a Files API upload followed by a text prompt.

```rust
let question = MessageParam::user([
    DocumentBlockParam::from_file_id(&file.id).into(),
    ContentBlockParam::text("Summarize this report."),
]);
```

The two entries are written differently. The document block is converted with `.into()`, whereas `ContentBlockParam::text(...)` is placed in the array as it is. In the code, `file` is the object returned by `client.files().upload(...)`.